**Q: My Linear × Claude Managed Agents bridge died at startup complaining about `.linear-tokens.json`. I take it the crash is deliberate and not a bug?**

Yes, it is deliberate. The bridge in anthropics/claude-quickstarts keeps its Linear tokens in `.linear-tokens.json`, and when that file is corrupt it stops at startup with this message:

```
FATAL: … .linear-tokens.json is not valid
```

It refuses to start because the alternative, reading the corrupt file as empty, would let any Linear workspace install the app. You have two ways to recover. Repair the JSON in the file, or delete the file and reinstall by visiting `/oauth/authorize` on the bridge's public URL.